**My understanding was that once you sign the contributor agreement for Anthropic's Claude for Financial Advisors plugin, whatever you stated in it is settled and you owe nothing further if things change. Is that how it works?**

No, there is a continuing duty. In Section 8 (Notification) of the Claude for Financial Advisors Individual Contributor License Agreement v2.2, you agree to notify Anthropic, PBC of any facts or circumstances you become aware of that would make your representations inaccurate "in any respect". Representations are the statements you affirm in the agreement, such as being legally entitled to grant the license (Section 4) and each Contribution being your original creation (Section 5). If you later learned that part of a Contribution was not your original work, for example, you would need to tell Anthropic.